The computer use tool gives Claude no direct connection to the computing environment it operates. The developer's application sits in between and does four things. First it receives Claude's tool use requests, and second it translates them into actions in its own environment. Third it captures the results, such as screenshots and command outputs, and fourth it returns those results to Claude through the Claude API.